Whether files can be deleted while an agent is still paused is a question to settle on any Kubernetes installation of self-hosted Claude Managed Agents that is behind the latest release. An operator who plans to leave an agent paused while investigating it shouldn't assume that the sessions' `/workspace` files are safe there. The setting whose behavior needs checking on such a release is `dispatcher.retentionDays`.